At quarter close, a finance controller at a retail group has to bill each business unit for the software it used and make the figures agree with the ledger. So far, Claude's cost has sat in one central IT line because nobody could say whose it was.

She should ask the company's administrator for a CSV export from the usage analytics dashboard in the Claude admin console. These exports of Team and Enterprise plan usage include spend per seat and per surface, and that detail makes them suitable for chargeback (billing costs back to internal units) and financial reconciliation of Claude for M365, the Excel, PowerPoint, Word, and Outlook add-ins. She can then match seats to business units in her own books.

This route holds only for users who sign in with their Claude accounts directly; deployments on third-party platforms rely on the cloud provider's billing console and the gateway's logging.